**The baseline score**

A baseline score is the evaluation result for your initial prompt, and it is expected to be low. Its value is that it gives you a clear starting point to improve from. In Claude Academy's "Claude with Amazon Bedrock" course, the naive athlete meal plan prompt, which asks "What should this person eat?", averaged only 2.3 out of 10 with a 0.0 percent pass rate across 50 test cases.